Yusuf handles administration for a dental practice. He tried to confirm the practice's details on Claude, the attempt did not go through, and he cannot tell what went wrong.

Identity and business verification on Claude can fail for a number of reasons, and five are worth checking:

- The photo is blurry.
- The document is unreadable.
- The ID has expired.
- The business registration number is incorrect.
- A technical issue occurred.

Because Yusuf is verifying on behalf of an organization, the registration number is relevant along with his photo ID. He can compare the number he typed with the practice's records, check the expiry date on the ID, and make sure the document is legible and the photo is sharp. The verification flow allows multiple attempts, so he can correct the problem and try again.